**Signing a user in to a site framed by an MCP App**

Claude gives an embedded website no session, so pass a token from your server through the view:

1. Add a server tool returning a short-lived, single-use token.
2. Set its `_meta.ui.visibility` to `["app"]`; a client can still let the model call it.
3. Call it from the view's script with `app.callServerTool()`.
4. Send the token to the frame by `postMessage`, targeting the site's exact origin.
5. On the site, check that `event.origin` is `https://` plus your connector's sandbox host.
6. Have the site send the token to your server, which grants a session only when `Origin` is the site's own origin.